**Removing a group's setting when a pilot ends**

`DELETE /v1/organizations/plugins/{plugin_id}/installation_settings/{target}`, with a group's ID as `{target}`, removes that group's installation setting so the group follows the organization again. In the Claude Enterprise Plugins API, this is the last step of a pilot, sent after the organization-wide value has been set. It matters because a group's setting replaces the organization-wide value for its members rather than adding to it. A leftover `available` setting would keep those members on `available`.